**Am I right that if I'm sitting on main, the commit-push-pr command from anthropics/claude-code has Claude make a new branch before committing?**

That's correct. Creating a new branch when on main is the first of four steps that `.claude/commands/commit-push-pr.md`, a Claude Code command file, tells Claude to carry out based on the current changes:

```
1. Create a new branch if on main
2. Create a single commit with an appropriate message
3. Push the branch to origin
4. Create a pull request using `gh pr create`
```

Only the branch step has a condition attached, namely being on main. After it, the changes go into one commit with a suitable message, the branch is pushed to origin, and `gh pr create` opens the pull request.